**`turn_complete` and `log_model_call`**

`turn_complete` in Anthropic's commerce-agents reference agents carries `usage` and `elapsed_ms`. The `usage` value comes from `usage_totals` in `commerce_common/turn.py` and sums the turn's model calls. Each call also logs one line with the same counters and its own time through `log_model_call`, on these two orchestrators:

```
shopping_agent_runtime.orchestrator
merchant_agent_runtime.orchestrator
```

The commerce-prompt-caching skill gives a simple reading of these numbers: zero cache reads on a conversation's second turn means the prefix changed.